The label printer at a seed bank accepts one level of key-value pairs and nothing deeper. A Java developer has Claude read field collectors' notes, and currently flattens each result by hand before printing. Every sample has an accession code, and wild-collected samples add a habitat.

Structured outputs in the Claude Java SDK can deliver the flat shape directly. The feature constrains Claude's reply to a JSON schema, which the SDK derives from a Java class. When that class inherits from another, the parent's properties sit beside the child's:

```java
static class Sample {
    public String accessionCode;
}

static class WildSample extends Sample {
    public String habitat;
}
```

Passing `WildSample.class` to `outputConfig` on a `claude-opus-5-6` request produces:

```json
{
  "accessionCode": "SB-204",
  "habitat": "chalk grassland"
}
```

No `Sample` sub-object appears. Holding a `Sample` as a field would be composition, which nests the output.